**SAP HANA CLI plugin: Excel export supported, or CSV only?**

Excel is supported. The data tools in the SAP HANA CLI plugin for Claude Code handle import and export in three formats: CSV, Excel and JSON. The same category also includes data quality profiling and validation, so it covers checking data as well as moving it in and out of an SAP HANA database. The plugin's marketplace listing shows the style of request with examples like "Export the PRODUCTS table to CSV" and "Profile data quality for the ORDERS table", both typed to Claude in plain language once the database connection has been configured.